To switch off up-front thinking on the Claude API, a request sets `thinking: {type: "between_tools"}`, and a model that doesn't accept the setting returns a 400 error. A client can find this out ahead of time, since such a model reports `supported` as `false`. Passing the check doesn't ensure success: the API may still refuse the request, for example over an effort level the model doesn't allow with that setting. The check is the Models API capability `thinking.types.between_tools`.